For a podcast show-notes generator, a developer has drawn a grid with Claude models as rows and effort levels as columns. She has been testing combinations against her eval to find the cheapest one that holds quality. Several squares remain empty, and she is unsure whether the grid must be filled in.

It does not have to be. In an eval-driven cost-reduction search this process is the model×effort walk, each model-and-effort combination is a cell, and the best configuration so far is the incumbent. The walk stops itself when two conditions hold together. No unprobed cell projects under the incumbent's cost, and the extension trigger, the signal for extending the walk, is quiet.

She projects the cost of each untested cell and compares it with the incumbent's cost. If none comes in lower and the trigger has not fired, the incumbent is the answer, even with empty squares remaining.